**Our monitor fires whenever thinking output stalls. Which stalls are expected?**

*Q: I alert when a Claude stream with summarized thinking produces no `thinking_delta` events for a stretch. It's noisy. What counts as normal?*

Three situations leave the stream without fresh thinking output, and none of them is a fault:

1. Claude can skip thinking altogether. The thinking block is optional, so the stream then opens with text.
2. Thinking can come in large chunks, with pauses between one chunk and the next.
3. On Claude Opus 5.6 and Claude Sonnet 5.6, the summary is held until the reasoning is finished, so it follows a pause. Thinking titles can show status during that wait.

An alert keyed only to missing `thinking_delta` events will trip on all three.